**Why a custom `/model` row is missing or grayed out**

A configured row may vanish from Claude Code's `/model` picker because the model is retired, the organization lacks access to it, or the row couldn't be parsed. A row sitting grayed out at the bottom, with a reason displayed, is one that can't be selected yet. Seeing the built-in lineup, filtered by the `availableModels` allowlist, is also the outcome when none of the configured rows survive. All of this comes from the per-session check Claude Code runs on `modelPicker` entries (v2.1.242 or later).